**Session cost looks inflated after resuming**

*I resume the same session across several Claude Agent SDK `query()` calls and add up each call's `total_cost_usd`. The sum grows far faster than it should. What am I doing wrong?*

You're double-counting. When the process exits normally, Claude Code saves the session's totals to the session transcript, and it restores them when a later call resumes or forks that session. Each result therefore already includes the session's earlier spend, and adding results counts that restored amount again.

Read the latest result instead: its `total_cost_usd` is the session total. It remains a client-side estimate. This behavior applies from Claude Code v2.1.277. On earlier versions, resumed sessions started their totals at zero. Summing is still correct for independent calls that use neither `resume` nor `continue`.